Project or folder, under the message box in Claude Desktop version 4 or later with Claude for Government, is where you add a folder for Claude to work in. Not everyone has this ability. After you add a folder, Claude asks whether it may change files there; select Allow. Describe the outcome you want, such as a one-page summary saved in that folder, and Claude works through the steps on its own. By default, it asks first if it needs another folder.